# Briefing: the NVIDIA BioNeMo Agent Toolkit plugin

**What it is.** The NVIDIA BioNeMo Agent Toolkit is a plugin listed in the Claude plugin marketplace on claude.com. Its listing page is at claude.com/marketplace/plugins/nvidia-bionemo-agent-toolkit.

**Who makes it.** The listing names NVIDIA BioNeMo as the maker. It also carries the label "Anthropic verified". These are two separate pieces of information: the plugin is NVIDIA BioNeMo's work, and the label is a mark shown on its marketplace entry.

**What it contains.** The plugin packages 40 NVIDIA BioNeMo skills. All 40 are described under one purpose, biomolecular research.

**What the skills cover.** The listing describes their range in this order:

1. Structure prediction
2. Docking
3. Genomics
4. Model fine-tuning and inference
5. Simulation
6. Workflow validation

In ordinary scientific usage, structure prediction means estimating a molecule's three-dimensional shape, and docking means estimating how one molecule binds to another. Genomics is the study of genomes. Fine-tuning is the further training of an existing model, and inference is running a trained model to get outputs.

**The listing's own wording.** The full description of the NVIDIA BioNeMo Agent Toolkit reads: "40 NVIDIA BioNeMo skills for biomolecular research: structure prediction, docking, genomics, model fine-tuning and inference, simulation, and workflow validation." The figure of 40 is a total for the whole plugin, spanning the six areas together.